Some Python callers of Claude Managed Agents want each new session to use the newest agent configuration, and others want the exact configuration they tested. Agents are versioned with sequential integers, so the tested one can be named by number. Sending the agent's type, ID and version number together holds the session to it:

```python
session = client.beta.sessions.create(
    agent={"type": "agent", "id": agent.id, "version": agent.version},
    environment_id=environment_id,
)
```

Callers who prefer the newest configuration pass the ID alone, as in `client.beta.sessions.create(agent=agent.id, environment_id=environment_id)`, which is the string shorthand for the latest version.